**I deleted memories without trouble in Claude Managed Agents, but I see no matching call for their versions. What am I missing?**

The two resources have different methods. Memories have `delete` but no `archive`. Memory Versions have neither: `redact` takes the place of a removal method. In the Python SDK:

```python
client.beta.memory_stores.memories.delete          # Memories
client.beta.memory_stores.memory_versions.redact   # Memory Versions
```

The full method set for Memory Versions is `list`, `retrieve` and `redact`, and Go names them `List`, `Get` and `Redact` under `client.Beta.MemoryStores.MemoryVersions`. These memory store endpoints are in beta under their own header, `agent-memory-2026-07-22`, which the SDK sets for you. Sending it together with `managed-agents-2026-04-01` on a memory store request returns a 400.